A freelance grant writer works with Claude on the same proposal over several weeks, and each new conversation begins with her explaining the funder, the budget and last week's decisions all over again. She wants something that lets Claude carry that knowledge from one session to the next.

One option is a plugin on the Claude marketplace at claude.com called Perseus Vault — Persistent Memory for Claude. Its purpose is to give Claude durable memory across sessions, which matches her problem of starting over each time. The listing describes the plugin as persistent, deterministic memory for AI agents and carries the tagline "They guess, we remember." She can find it under that name in the marketplace, where the page offers an "Add to Claude" link.